**From severity to owner to escalation in the On-Call Kit policy**

Anthropic's On-Call Kit (GitHub repository anthropics/oncall-kit) is a reference implementation, not maintained, that puts Claude in a team's incident channel. Its template `templates/ONCALL.md` holds the team's standing on-call policy, and several of its parts decide how loudly a finding is raised and who hears it.

Severity comes first. The template has three norms: Page (any hour), Business-hours ping, and Morning log line. The team writes definitions for the first two, and the third takes everything else. A separate slot names how to check whether a deploy is in progress, which may be the `deploys` capability binding, a channel or a calendar.

Ownership comes from the routing tree, a table that maps failure classes to owner groups. The setup's Mine phase drafts it from CODEOWNERS combined with who actually responded, and the Interview phase resolves conflicts. Group handles must be real. One row has a fixed instruction: anything company-blocking is escalated immediately. Under CLAUDE.md rule 12, the policy lets Claude mention an owner only when the tree names one for the diagnosed class.

If a page-severity finding goes without human acknowledgment for the number of minutes that the team set, it escalates to the next handle up the ladder. The policy allows "One escalation only — never a loop." Only an explicit affirmative from a person counts as acknowledgment: "ack", "on it", or a designated reaction. Bot posts, alert traffic and passive emoji do not.

Should the escalation also go unacknowledged, a terminal step applies, which the team has chosen deliberately from three options: repeat-page through the pager's escalation policy, post to a wider channel, or accept an "unattended until morning" posture.